**Low or missing token counts after a failed request**

After a Claude Messages API request fails or gets canceled, two OpenTelemetry spans for the same request may disagree, with one showing fewer tokens or none. The span with the smaller or absent numbers is the one from the Anthropic SDK. It takes its token usage from whatever the response reports, so it can fall short of the span that the Claude API emits.